**Three hundred reads a minute, ten of them validations**

Listing plugins, fetching versions, downloading files, and validating marketplaces all draw from one pool of 300 requests per minute for a Claude Enterprise organization, which is the read limit of the Plugins API. Validation is capped further. Alternating between `validate_repository` and `validate_archive` gains nothing, because the two endpoints share one allowance of 10 requests per minute on top of the read limit. A validation is measured against both limits before its body is read.